Daniel maintains a tutoring website with Zoom meetings embedded in the browser. He wants to show an "AI help available" badge only in sessions where Zoom's assistant can be used, and he wonders whether his page can switch it on.

According to the AI Companion Integration guide in the partner-built Zoom plugin (anthropics/knowledge-work-plugins), the Zoom Meeting Web SDK offers a call that checks whether AI Companion, Zoom's set of AI meeting features such as summaries and transcripts, is available:

```javascript
const aiCompanionStatus = ZoomMtg.getAICompanionStatus();
```

The guide adds that the features themselves are governed by meeting settings, and that the SDK respects AI Companion settings made at both the account level and the meeting level. Daniel can base his badge on the status check, while the place to change what is allowed is the account's or the meeting's settings.